To keep an RBAC (role-based access control) Group of an Anthropic organization in Terraform code, a configuration needs a resource type that represents such a group. Anthropic's Terraform provider, installed by `terraform init` from the Terraform Registry with `source = "anthropics/anthropic"`, supplies one under the name `anthropic_rbac_group`. Because the provider is beta pre-release software, configurations that use it may need updating if breaking changes arrive.